**What wording should I use to get Claude to write my tool schema?**

I heard that Claude can generate the JSON schema for a Claude API tool from the function's code. I never know how to phrase these requests. Is there a prompt that fits?

**Answer:** Paste in your function's code, attach Anthropic's tool use documentation, and send something like this:

```text
Write a valid JSON schema spec for the purposes of tool calling for this function. Follow the best practices listed in the attached documentation.
```

The prompt refers to two things that you must supply: "this function" is the code you pasted, and "the attached documentation" is the tool use documentation. The wording doesn't need to match exactly. When Claude returns the schema, copy it into your code file.